**The Claude Desktop data folder**

The Claude Desktop data folder is where Cowork (local mode) keeps most of its data. Its location depends on the operating system:

* macOS: `~/Library/Application Support/Claude`
* Windows: `%APPDATA%\Claude`, or `%LOCALAPPDATA%\Packages\Claude_pzs8sxrjxfjjc\LocalCache\Roaming\Claude` for the installer downloaded from Anthropic

Because Windows has two possible paths, an administrator should check both for a folder named `local-agent-mode-sessions`, which contains the Cowork task folders.